**Independent evidence of which model ran**

Nothing in an eval's scores has to look wrong when a different model quietly handles the requests, yet such scores are worthless as measurements. In a Claude API eval, the response's `model` value may be the only place where the swap surfaces. Some providers also make usage or billing records available, and these offer a second line of evidence. Where they exist, a single cross-check of the eval's aggregate against them backs up the `model` check.